# Loud and silent loss of preserved thinking

Claude models with preserved thinking, among them `claude-mythos-5-2`, `claude-sonnet-5-6` and `claude-haiku-5-5`, can read their earlier reasoning when an application sends thinking blocks back. The API's prefix check fails a block if content ahead of it changed after it was produced. Monitoring has to cover both the failures that announce themselves and the losses that don't.

The loud case is the 400 error saying that the block is bound to a different conversation. A production system should log every occurrence and recover in code, so that the conversation continues. An application that leaves `thinking.block_binding.prefix_mismatch_behavior` unset has a different job: failing thinking can get through to Claude, so its production traffic needs watching for that.

Five things can cost Claude earlier reasoning while raising no error:

1. the `"drop_block"` setting, which drops invalid blocks
2. a batch item
3. a switch of model
4. a move to another account
5. code that sends no thinking back

When requests carry the beta header `thinking-binding-controls-2026-08-01`, the first four each leave an entry behind. The last leaves no entry, and the way to detect it is to inspect outgoing requests for `thinking` blocks.

The same caution applies to test results. A clean run is one with no error and no `prefix_binding_mismatch` entry in the response's `input_transformations` array, and it establishes only that the blocks checked in those particular sessions were valid. If the code discards all thinking, the session produced none, or the model lacks preserved thinking, the clean result carries no information. It is equally empty when the beta header was omitted and the model might let failing blocks through with no error.